Last quarter Kenji's team let Claude reach an internal service that checks Claude's identity token itself. Now they are adding an OAuth 2.0 server, and Kenji reused the familiar address. Claude Tag replied: "That address is already connected as a gateway. Enter your authorization server's own addresses, or remove the gateway first."

In Claude Tag's federated agent access, a gateway is a service that verifies the token on every request, while an authorization server exchanges it for an access token. The message means one of two values Kenji entered, the token endpoint or the **Issuer URL**, is the address of a gateway connected in one of the organization's bundles. He checks both fields. If the address was a mistake, he enters the server's own addresses. Otherwise he deletes that gateway's connection from its bundle first, then connects the server.